`bedrock-runtime` and `bedrock-mantle` are Amazon Bedrock endpoints, and each maps to different functions in the Anthropic Go SDK's `bedrock` package. On `bedrock-runtime`, where the `InvokeModel` API is used, call `bedrock.WithLoadDefaultConfig(ctx)` or `bedrock.WithConfig(cfg)`. On `bedrock-mantle`, call `bedrock.NewMantleClient`, which streams over SSE (server-sent events). One import covers both cases.

```go
import "github.com/anthropics/anthropic-sdk-go/v2/bedrock"
```